A storm is approaching, and a utility dispatcher has more at-risk areas than crews. He must decide where technicians go first, how to work with neighboring utilities, and how to get parts to the right place.

Anthropic's customer story on IFS Nexus Black describes how Resolve, the company's AI assistant built on Claude, handles disaster response. Resolve assesses when storms could intensify and identifies which areas face the highest risk of disruption. Utility technicians are then directed to the highest-priority sites, and teams across different utilities are coordinated for a faster response. Once a technician is on-site, Resolve acts as an extension of the engineer's expertise. It advises on repairs based on image or video capture, and it automatically redirects essential parts. The dispatcher's three questions about priority, coordination and parts each correspond to one of these steps.